# Questions and answers on the November 2026 Claude Marketplace update

**When was the update announced, and what did it cover?**
Anthropic announced it on November 4, 2026. It added agents and products for security, developer infrastructure, creative work and productivity to Claude Marketplace, where teams find partner tools and services for use with Claude.

**How large was the marketplace at that point?**
It listed over 25 partner agents and products.

**Which companies supplied productivity apps and development infrastructure?**
The productivity apps came from Asana, Glean, monday and Zoom. Datadog and Netlify supplied the development infrastructure.

**Which partners addressed security?**
Five did: Chainguard, Checkmarx, Cyera, Rubrik and Tanium, grouped as products and agents for securing code and systems.

**What was added for marketing and creative work?**
AirOps, Runway and Webflow made up that group.

**Which listing deals with AI search for marketers?**
AirOps does. Anthropic describes it as providing an agentic platform that covers AI search strategy, content and multichannel execution. Marketing teams can use it to analyze how their brand performs in AI search and to tie the results to pipeline and revenue.

**Which listing works with media such as video?**
That is Runway, which both generates and edits video, images and audio. It helps creative and marketing teams take a brief through to finished assets, and it lets them edit footage with natural language.

**How do AirOps and Runway differ for a marketing team?**
AirOps is described in terms of search strategy, content, execution across channels and measurement against pipeline and revenue. Runway is described in terms of producing and editing the video, image and audio assets.